Two people share a rollout at an insurance broker: Nadia edits the LiteLLM configuration, and Owen fills in the Claude Desktop settings. Nadia is unsure what to enter for the party that issued the tokens, and she has seen several similar-looking Microsoft addresses.

In Claude Desktop gateway single sign-on, LiteLLM's `JWT_ISSUER` must match the `iss` claim, which names the issuer, of the token that the gateway receives. By default Claude Desktop sends an ID token, and the `iss` of that token is the **Issuer URL** entered in the app. Nadia therefore copies the value that Owen enters under **Gateway SSO IdP (OIDC)**. For Microsoft Entra ID it goes under `environment_variables` in `config.yaml`:

```yaml
environment_variables:
  JWT_ISSUER: https://login.microsoftonline.com/YOUR_TENANT_ID/v2.0
```

`YOUR_TENANT_ID` stands for the Directory (tenant) ID. The same block also needs `JWT_PUBLIC_KEY_URL` and the required `JWT_AUDIENCE` line.